Accepting `code_execution_20260120` or a later tool version is not enough on Claude Haiku 4.5, which takes those versions but cannot call your tools from code. The models that can do so are the Opus models claude-opus-5-6, claude-opus-5-5, claude-opus-5, claude-opus-4-8, claude-opus-4-7, claude-opus-4-6 and claude-opus-4-5-20251101; the Sonnet models claude-sonnet-5-6, claude-sonnet-5-5, claude-sonnet-5 and claude-sonnet-4-6; claude-haiku-5-5; the Fable models claude-fable-5-2, claude-fable-5-1 and claude-fable-5; and the Mythos models claude-mythos-5-2, claude-mythos-5-1, claude-mythos-5 and claude-mythos-preview. These are the supported models for programmatic tool calling on Claude Platform.